Traditional enterprise AI deployments take 6–12 months to go live, according to an Anthropic customer case study that treats this span as the industry standard. Against that baseline, the case study reports a time to production of 4–8 weeks for Athena Intelligence, a startup whose autonomous agent runs on Claude. A second headline result concerns analysts: multi-step workflows that used to take days are finished in hours on Athena.